More logging was the first idea when a donor thank-you note generator on Azure Functions could not sign in to Claude. The developer printed the whole error and still learned only `401`, `authentication_error`, `Authentication failed`. A failed Workload Identity Federation (WIF) exchange, where a Microsoft Entra token is traded for an Anthropic access token, returns an opaque response that hides the cause.

Start at the authentication history page of the Claude Console, `https://platform.claude.com/keys/workload-identity?tab=history`, which shows the deny reason. Next, decode the Entra token and hold its claims against the Anthropic configuration:

- `iss` against the issuer's `issuer_url`
- the gap between `iat` and `exp` against `max_jwt_lifetime_seconds` (managed identity tokens need `86400`)
- `aud` against the federation rule's `audience`
- each claim that the rule matches against the claims the token really carries